**If I set a budget on a Claude Managed Agents session, does the work that a workflow run hands to other agents slip past it?**

No. Model requests from a workflow run count toward the session's budget. A workflow is a program the session's agent writes to run many agents and combine their results, and a run is one execution of it (dynamic workflows, in beta under the `managed-agents-2026-04-01` header).

The run itself carries no price. You pay for the tokens its agents use, billed the way the session's other tokens are, at each model's rates. Cache-read prices differ by model, so don't apply one figure to all of them. When you set the budget, its amount is in cents: "500" is $5.